A paging loop over Compliance API sessions or session messages cannot wait for `has_more` to turn `false`, since the session endpoints leave that field out. The final page is instead recognized by a `null` in `next_page`. Other Claude Platform Compliance API endpoints that paginate with a `page` token, including organizations, roles, and project attachments, signal the end in the other way: the client stops once `has_more` equals `false`.